**What does legal-builder-hub keep track of after setup, and can I change it?**

The `legal-builder-hub` plugin, part of Anthropic's claude-for-legal repository, maintains three things. One is your practice profile, which holds your trusted sources, update preferences and deployment context. Another is `allowlist.yaml`, a file that gates installs of community legal skills. The third is an install log. During the cold-start interview, the plugin's setup step, your practice profile and update preferences are written into a plain-text file, and the plugin reads from that file every time. None of it is locked in: everything can be changed later.